A startup making a code review bot resends the same style guide with each pull request and is comparing models on cost before choosing one. The founder needs figures for storing and rereading that repeated text.

Prompt caching on the Claude API prices writes (saving a prompt prefix for 5 minutes or 1 hour) and hits (reusing it) separately. Per million tokens:

| Model | Base input | 5m write | 1h write | Hit | Output |
| --- | --- | --- | --- | --- | --- |
| Claude Opus 5.6, Opus 5.5 | $4 | $5 | $8 | $0.20 | $20 |
| Claude Sonnet 5.6, Sonnet 5.5 | $2 | $2.50 | $4 | $0.10 | $10 |
| Claude Fable 5.2 | $8 | $10 | $16 | $0.20 | $40 |

Claude Fable 5.2 has twice the base input price of Claude Opus 5.6, but a cache hit costs $0.20 on both. The two Sonnet models cost half the Opus figures in every column.